Monday at 8 a.m., a fitness platform's scheduler releases every member's weekly workout plan request to the Claude API simultaneously. Many fail with 429, and a retry loop resends them immediately, which fails again.

If `error.details.error_code` on these Messages API responses is `ramp_limit_exceeded`, the job has hit a ramp limit, the cap on how fast an organization's token usage on a model can grow. Recovery has three parts. First, wait at least the number of seconds given in the `retry-after` header before retrying. Second, hold traffic at a level where requests succeed. Third, raise it by at most one step per minute, the step being the amount that usage can exceed its recent per-minute peak.

The scheduler itself also needs a change. Scheduled or bulk jobs should start at a low rate and spread requests evenly, so the plans should leave through a paced queue.